Claude in Cowork and Claude in Microsoft 365 are different tools meant for different moments. Claude Cowork builds finished deliverables by working across many sources. Claude in Microsoft 365, an add-in inside Word, Excel, PowerPoint and Outlook, refines, debugs and shapes a file the user is already working on, and it carries that file's context into other documents being built.